**Giving a feature to one team only in Claude Enterprise**

Suppose only the Marketing group should have Cowork in a Claude Enterprise organization. Switching Cowork off for the whole organization and granting it through Marketing's custom role doesn't work, because a role can't grant something the organization has disabled. For settings managed by role-based permissions, a member gets access only when both the organization setting and the role setting are on. The working arrangement is to have an Owner enable the feature at the organization level in Organization settings > Capabilities and let custom roles decide which groups receive it.